**Knowing whether a deleted job was a wakeup (TypeScript Agent SDK)**

Some scheduled jobs are wakeups, such as those set by the `ScheduleWakeup` tool in the Claude TypeScript Agent SDK. When one of them is deleted on Claude Code v2.1.321 or later, the result carries `endedLoopWakeup: true` alongside the deleted job's `id`. The flag's type has no `false` value, so it is either `true` or absent. This result is `CronDeleteOutput`, and the tool behind it is `CronDelete`.

```typescript
function logDeletion(output: { id: string; endedLoopWakeup?: true }) {
  if (output.endedLoopWakeup) console.log(`Deleted wakeup ${output.id}`);
}
```